# Decision guide: changing the budget of a Managed Agents session

A budget is the spend ceiling enforced on a session in Managed Agents, a beta feature of the Claude API. It is changed through the `budget` body parameter of Update Session, `POST /v1/sessions/{session_id}`. The change is permitted as long as the session is in a non-terminated status. Work through these questions before sending anything.

**Did the session have a budget at creation?** If not, Update Session cannot supply one, and an attempt fails with reason `budget_create_only`. A session that needs a ceiling has to be created with it.

**Should the ceiling stay as it is?** Leave `budget` out of the body, and the current value is preserved while other fields change.

**Should the ceiling be a different amount?** Send a budget object, which replaces the existing budget. The amount is expressed in cents (`"500"` is $5). Two checks apply:

- A lowered `max_list_cost` has to stay above the list cost that the session has consumed so far. Landing exactly on that cost, or under it, produces a rejection with reason `budget_not_raised`.
- Each model that the session can run needs a public list price. Otherwise the reason returned is `model_not_budgetable`.

**Should the ceiling disappear?** Send null:

```json
{"budget": null}
```

Removal is one-way, because a removed budget cannot be re-added to that session. If the session only needs more room and should remain capped, replace the budget with a higher one and do not remove it.